**Similar platform names, different PDF rules for Claude**

Claude reads PDFs on several cloud platforms, and some of their names differ by only a few words. Those words decide two things: which APIs offer PDF support, and which kinds of source a PDF may use. A source is the part of a `document` block that supplies the file. A base64 source embeds the encoded PDF in the request, while a `file_id` source points to a PDF uploaded through the Files API.

On the AWS side there are three names. Claude Platform on AWS behaves like the Claude API: PDFs work with all models in the Messages API and in Managed Agents. Amazon Bedrock also covers all models in both APIs, yet it accepts base64 sources only. Amazon Bedrock (bedrock-runtime) has the same base64-only rule, and its PDF support comes through the Messages API.

Google Cloud has two names. Claude Models on Google Cloud (Anthropic managed) belongs with the Claude API, offering PDFs on all models through the Messages API and Managed Agents. Claude Models on Google Cloud (Google managed) belongs with bedrock-runtime: all models, the Messages API, and base64 sources alone.

Microsoft Foundry is a single name with a condition attached. All models process PDFs there through the Messages API, and a request that uses a `file_id` source needs a Hosted on Anthropic deployment.

| Platform | APIs with PDF support | Source condition |
| --- | --- | --- |
| Claude API | Messages API, Managed Agents | None |
| Claude Platform on AWS | Messages API, Managed Agents | None |
| Google Cloud (Anthropic managed) | Messages API, Managed Agents | None |
| Amazon Bedrock | Messages API, Managed Agents | Base64 only |
| Amazon Bedrock (bedrock-runtime) | Messages API | Base64 only |
| Google Cloud (Google managed) | Messages API | Base64 only |
| Microsoft Foundry | Messages API | `file_id` needs Hosted on Anthropic |